**Where should the files go when I have Claude Cowork prep my week? Right now they'd end up scattered.**

Make one folder per week, named Week-of-<date>, and point Claude at it as the working folder. An example is `Planning / Week-of-2026-04-27`, selected in Cowork's chat bar. The week-ahead doc, each meeting's agenda and any prep notes you add during the week all land there together, so the folder might hold `week-ahead.md`, `staff-meeting-agenda.docx` and `open-items-carryover.md`. Because the briefing, agendas and your own notes build up in a single place, a Friday retro can read straight from that folder.